Behind `cma-server-admin login`, the command that signs a developer in to a self-hosted Claude Managed Agents server, is a native ("public") application registered in the identity provider. It has three properties:

* It has no client secret.
* Its grant is the authorization code grant with PKCE.
* Its redirect URI is `http://127.0.0.1/callback`.

The third property has exceptions. Microsoft Entra ID takes `http://localhost/callback`, and a provider that requires the port in the redirect URI takes a fixed-port URI such as `http://127.0.0.1:8123/callback`.